**Fields of a `plugin_marketplace_validation_report`**

`plugin_marketplace_validation_report` is the `type` value in the example 200 response of Validate Plugin Marketplace Repository (Plugins API, Claude Enterprise organizations). Its other top-level fields are `valid`, `commit_sha`, `ref`, `total_plugin_count`, `manifest_error`, `manifest_error_code`, `plugin_errors` and `plugin_warnings`. Each plugin error has `name`, `error` and `error_code`; each plugin warning has `name` and a `warnings` list.

```json
{
  "commit_sha": "9fceb02d0ae598e95dc970b74767f19372d61af8",
  "manifest_error": "manifest_error",
  "manifest_error_code": "marketplace_sync_manifest_not_found",
  "plugin_errors": [
    {
      "error": "error",
      "error_code": "marketplace_sync_plugin_missing_manifest",
      "name": "name"
    }
  ],
  "plugin_warnings": [
    {
      "name": "name",
      "warnings": [
        {
          "error_code": "marketplace_sync_zipball_symlink_dangling",
          "message": "message"
        }
      ]
    }
  ],
  "ref": "main",
  "total_plugin_count": 0,
  "type": "plugin_marketplace_validation_report",
  "valid": false
}
```